**Start from the observed bottleneck**

More settings to tune and more interactions to reason about: that is the price of each additional context strategy in an agent built on the Claude API. The advice that follows from it, given in the Claude Cookbook on context engineering (March 20, 2026), is to look at where the agent is really struggling and start there. A long accumulating dialogue points to compaction, which summarizes the window. Piles of tool output that can be fetched again point to tool-result clearing. Knowledge lost between sessions points to the memory tool. The first two are enabled with beta headers, and memory is a standalone tool.